While adding a CSV export to a choir's membership tool, Claude Fable 5.2 notes that a date function two lines away mishandles leap years, then leaves it broken. The volunteer developer, who wrote the whole codebase, wanted it fixed.

His prompt never said whose code it was, and that detail matters to Claude Fable 5.2. In Anthropic's testing on small coding tasks, when a prompt said nothing about who owns the code, Claude Fable 5.2 tended to add to the existing structure and to report nearby problems instead of fixing them. The finding is a tendency observed on small tasks, not a guarantee for every request.

He should state ownership in the prompt, for example: "I own this repository, and you may fix bugs you find near the change." The Prompting Claude Fable 5.2 guide covers this under "Say who owns the code."